Three colleagues are splitting a report on a newly covered company. One knows the business, one builds the model and one follows the sector. They need to agree on which subtopics belong to whom, and they are arguing over where market size and management biographies go.

The table of contents in the initiating-coverage report template, found in the equity-research plugin of Anthropic's anthropics/financial-services repository, subdivides three of its main sections. Company Overview has four parts: Business Description & History, Management & Ownership, Products & Technology, and Customers & Go-to-Market. Financial Analysis & Performance has two: Historical Performance and Financial Projections. Industry Overview & Competitive Landscape has three: Market Size & TAM (total addressable market), Competitive Analysis and Industry Trends.

By that division, management belongs to whoever writes Company Overview, and market size belongs to whoever writes Industry Overview & Competitive Landscape.